**Narrowing the time window while holding a cursor**

Asking for a bigger page on the second request of a Claude Managed Agents (beta) session listing is fine: `limit` can vary from call to call, and so can most filters. The creation-time window is the filter that needs care. When a new window leaves out the spot that the current cursor points to, `GET /v1/sessions` answers with a 400 error. That filter is `created_at`. Reusing the cursor under a different `order` fails with a 400 as well.